A newly hired IT administrator at a furniture retailer needs to report the token-per-minute caps on the marketing team's Claude workspace. She has searched the password manager for an Anthropic API key and found none. The company uses Claude through Google Cloud (Anthropic managed).

On that platform, the List Workspace Rate Limits request (from the Claude API's beta reference) authenticates with Google credentials rather than an Anthropic API key. The bearer token comes from gcloud application default credentials, printed inline by the `gcloud` command-line tool:

```bash
-H "Authorization: Bearer $(gcloud auth application-default print-access-token)"
```

The header has the same `Authorization: Bearer` form as at `api.anthropic.com`, where the value is `$ANTHROPIC_API_KEY`; what differs is the token. She attaches it, together with `anthropic-version: 2026-10-21`, to a GET request for `https://claude.googleapis.com/v1/projects/$ANTHROPIC_GOOGLE_CLOUD_PROJECT/locations/global/claudeOrganization/invoke/v1/organizations/workspaces/$WORKSPACE_ID/rate_limits`.